A translation agency runs a dozen small services on the Claude API, each pinned to a different older model. The lead engineer keeps a sticky note of things that broke in past upgrades and wants to know which change belongs to which version.

Two thresholds organize the note. From Claude 4.6 onward, services should move from extended thinking to adaptive thinking and control thinking depth with effort. Also from Claude 4.6, prefilling the last assistant turn, meaning writing the start of Claude's reply in the request, is no longer supported, and the same is true of Claude Mythos Preview.

From Claude 4.7 onward, a request containing `budget_tokens` returns a 400 error. The agency's Java and PHP services spell it `budgetTokens`, and its C# and Go services spell it `BudgetTokens`, so the audit must search for all three spellings.